**Incident review: a backgrounded refactoring skill in Claude Code**

A developer discussed a rename with Claude in an interactive terminal session, then invoked a skill with this frontmatter:

```yaml
---
name: apply-rename
description: Apply a rename across the codebase
context: fork
---
```

The skill ran in a background subagent. Three things went wrong.

**The agreed names were not used.** The developer assumed that `context: fork` copies the current conversation. It doesn't. Forking the conversation would have handed over everything discussed, and that is the option for work depending on history. The skill's subagent started without it.

**One step lacked its tool.** Running in the background restricts the subagent to the narrower tool set for background subagents. The exemption for conversation forks didn't help, because a skill's subagent is a regular agent type.

**`/rewind` left changes behind.** Edits from a backgrounded forked skill fall outside the session's checkpoints. The rewind restored the files that Claude had already edited in the conversation, and the skill's edits to other files remained. The developer reverted those with git.

**Follow-up.** The names are now written into the skill body, and `background: false` was added, which makes Claude Code wait for the result and keeps the full tool set. The team also noted that a test run might not reproduce background behavior. Claude Code waits anyway under `-p` or the Agent SDK, with `CLAUDE_CODE_DISABLE_BACKGROUND_TASKS` set to `1` (which also disables other background task features), while an earlier invocation of the same skill is unfinished, and when a session-scoped scheduled task triggers the skill.